The Node.js/Express example in the Zoom plugin's Web SDK Embedding guide sets the Cross-Origin-Opener-Policy (COOP) and Cross-Origin-Embedder-Policy (COEP) headers through middleware. The function passed to `app.use` calls `res.setHeader` once for each header and then calls `next()`. The guide, part of a partner-built Claude plugin, gives it as a server setup for cross-origin embedding with SharedArrayBuffer.

```javascript
app.use((req, res, next) => {
  res.setHeader('Cross-Origin-Opener-Policy', 'same-origin');
  res.setHeader('Cross-Origin-Embedder-Policy', 'require-corp');
  next();
});
```